**Cowork on a laptop, deleted project: where does the cost go?**

*An employee kept using Cowork on their own machine for a project that had been deleted. I can't find all of that usage under the project's ID.*

Look in the rows with no project ID. In a Usage and Cost Analytics API report grouped by project and project tag, some usage from Claude Code or Cowork on a person's own computer is reported without a project if it's for a project that the person can't open. Deletion is one reason. The project could also be outside your organization, or be another person's private project. These rows are expected, and they have no tag value either. Reports by project and project tag are a beta feature with the header `analytics-usage-cost-2026-08-24`.